Priya manages infrastructure at a logistics company. She has a key in AWS KMS and wants her organization's Claude workspaces to be able to encrypt their data with it, but she isn't sure which address her first script should call.

The Claude API's Create External Key endpoint handles this. It creates an external key config, a record of the KMS provider's identity and auth coordinates that is owned by the caller's organization. Priya sends a POST with a JSON body to `https://api.anthropic.com/v1/organizations/external_keys`, using three headers:

```bash
curl https://api.anthropic.com/v1/organizations/external_keys \
    -H 'Content-Type: application/json' \
    -H 'anthropic-version: 2026-10-21' \
    -H "Authorization: Bearer $ANTHROPIC_API_KEY" \
    -d '{
          "provider_config": {
            "kms_arn": "arn:aws:kms:us-east-1:111122223333:key/abcd1234-5678-90ab-cdef-000011112222",
            "type": "aws"
          }
        }'
```

She leaves out `user_profile_id` because this is her organization's own key. A customer's key must include that field. The key encrypts data only after a workspace attaches to the config.